**How does Deloitte decide which effort level to run Claude Opus 5.5 at?**

Deloitte looks for the lowest effort setting that consistently meets a quality standard it sets for each task. Effort controls how much a model reasons, checks and explores before answering. The consultancy tests Claude Opus 5.5 on two kinds of work its consultants handle regularly: reviewing code for bugs, and analyzing a business problem and recommending what to do. When a new type of work comes up, Deloitte runs the evaluation again. Averages are only part of the judgment. Carl Bennett, CIO of Deloitte Consulting LLP, put it this way: "We look at the average, but we also look at what the model got wrong. One missed bug or one bad calculation can matter."